Rafael runs the backend for a chat app and objects to an audit listing his login parser as reachable before login. Of course it is, he says; it has to be.

The early reachability audit of the attack-surface-analysis skill, in the Claude Security plugin for Claude Code, separates such cases by intent. An item is **intended-early** when its function requires running before the boundary, such as authentication: identity cannot be checked without parsing the credential, and a session cannot be negotiated without parsing the hello. Rafael's parser fits here.

An item is **unintended-early** when nothing about its function requires early execution and the reachability follows from dispatch structure, a missing or late guard, or an ordering accident. Unintended-early items are findings, while intended-early items go on the audit-attention list for scrutiny.